**A short C# program that shows Claude SDK spans in the terminal**

Two statements are enough to watch OpenTelemetry spans from the Anthropic C# SDK appear as console output. The first builds a tracer provider that listens for the SDK's spans, and it needs to run before any Claude API call that should be traced. The second creates the client.

```csharp
using Anthropic;
using OpenTelemetry;
using OpenTelemetry.Trace;

using var tracerProvider = Sdk.CreateTracerProviderBuilder()
    .AddSource("com.anthropic.sdk.csharp*")
    .AddConsoleExporter()
    .Build();

AnthropicClient client = new();
```

The chain starts at `Sdk.CreateTracerProviderBuilder()`, and the printing comes from `AddConsoleExporter()`.